**A guided tour of Claude Code 2.1.349 in VS Code**

Open the chat panel first. The `claudeCode.transcriptWidth` setting gained an option named `full`, which lets the chat fill the panel in the new look. The plan tab now follows the same setting in the new look, so plans can be wider than before.

You may see a notice next, and it shows only once. It appears when `~/.claude/CLAUDE.md` no longer loads because `CLAUDE_CONFIG_DIR` is set.

Now edit a file without saving it and ask Claude about it. Autosave was improved for this case: it also saves a file before Claude reads it with a simple shell command such as `cat` or `head`, and before some `sed` edits.

Then give Claude a browser task. When Claude in Chrome is enabled by default, it follows the session's permission mode, the setting that governs when Claude asks before acting. The result is that auto mode and bypass mode no longer ask before browser actions. Check which mode the session is in before you start if you expect those questions.

Finally, step away while background tasks run. After 8 consecutive turns started by background tasks, prompt suggestions show up less often, which saves usage until you return. That change is not specific to VS Code, since cloud sessions and the desktop app received it in 2.1.349 as well.